A car wash chain's developer is writing tests with fake responses for the code that stores Claude's service secrets, and every mock returns `400`. Three cases are wrong.

Errors on a Bundle's credentials in the Claude Tag API (beta, Claude Enterprise organizations only) are `400` apart from these:

| Status | Code | Meaning |
|---|---|---|
| `409` | `credential_already_exists` | Another credential in the Bundle has the same `allowed_hosts` and `path_prefixes` |
| `409` | `credential_host_in_use` | A read-only credential in the Bundle covers one of your hosts |
| `503` | `create_outcome_unknown` | The API couldn't confirm that it added the credential |

Since the two `409` responses share a status, the mocks should include `error.details.error_code` so the handler can tell them apart. For the `503`, resend the request, which adds no duplicate.